Priya runs the observability stack at a logistics company. Her team already collects traces with OpenTelemetry, and she wants the Claude API to export its spans to her team's collector too. She needs to know where to tell Anthropic about that collector.

The Claude API handles this through its Telemetry Destinations endpoints, which all live under the path `/v1/organizations/telemetry_destinations`. A telemetry destination is an OpenTelemetry destination to which the API exports spans, and it is registered for the organization. To create one, Priya sends a `POST` to the base path:

```
POST /v1/organizations/telemetry_destinations
```

That call registers the OpenTelemetry destination for her organization. The other operations share the same prefix: a `GET` on the base path lists destinations, while retrieving, updating, deleting and testing a single destination use paths that add its `{destination_id}`.